**Redis commands behind Agent SDK transcript storage**

An `RPUSH` and an index update grouped in one `MULTI` is how new transcript entries get written, and `LRANGE 0 -1` is how a transcript gets read back. The first pattern is the `append()` method and the second is the `load()` method of `RedisSessionStore`, the reference session-store adapter for the Claude Agent SDK for TypeScript. Since eviction would silently drop this session data, Redis should run with `maxmemory-policy noeviction` or a dedicated DB. The class is an unpublished example rather than production-maintained code.